Listing what an Agent Skill can do is half of the job, because Claude also needs the circumstances that call for the Skill. A PDF Skill whose metadata stopped at "Extract text and tables from PDF files, fill forms, merge documents" would state no triggers. Appending a sentence about file types and user mentions completes it:

```yaml
description: Extract text and tables from PDF files, fill forms, merge documents. Use when working with PDF files or when the user mentions PDFs, forms, or document extraction.
```

That closing sentence of the `description` field in `SKILL.md` is the "Use when" clause.